**Image resolution limits, Claude Opus 5.6 vs Claude Haiku 4.5?**

They sit on different tiers. Claude Opus 5.6 is on the high-resolution tier, which covers Claude 4.7 and later models: up to 2,576 px on the long edge and 4,784 visual tokens per image. Claude Haiku 4.5 is on the standard tier, which covers all other models: up to 1,568 px on the long edge and 1,568 visual tokens. A visual token is one 28×28-pixel patch of the image.

The tier follows from the model that you call. High resolution is automatic on Claude 4.7 and later, with no beta header to send and nothing to opt into in your client. Large images can cost more tokens on that tier, up to roughly three times as many.